A technical writer named Tobias has built a helper for his team's Claude Code plugin, but its instructions say little more than "review the docs well." He wants a checklist for what those instructions should contain.

The plugin-dev toolkit's agent-development skill gives one for an agent's system prompt, the Markdown body of the agent file that defines how the agent behaves. According to the skill, a good system prompt:

- is specific about responsibilities
- provides a step-by-step process
- defines the output format
- includes quality standards
- addresses edge cases
- stays under 10,000 characters

The skill's matching warnings are against being vague or generic, omitting process steps, leaving the output format undefined, skipping quality guidance and ignoring error cases. Tobias's one-liner is vague and lacks all of these parts. He fills in the skill's template headings instead: "Your Core Responsibilities," "Analysis Process," "Quality Standards," "Output Format" and "Edge Cases."